**Ctrl+C and Ctrl+D in the session terminal view**

Two keys close the terminal view that `ant beta:sessions connect` opens: Ctrl+C, and Ctrl+D provided that the input line is empty. Both only detach. The Claude Managed Agents session on the other end is not stopped and goes on running. Whenever you run the command again with the same session ID, the `ant` CLI (1.32.0 or later) loads the session's full history.